Adaptive thinking on Claude Mythos 5.1 is always on. In this mode the model itself decides how much to think, and the effort parameter steers that decision. On the Claude API, effort defaults to `high` for Claude Mythos 5.1. Extended thinking is a different mode: it is the manual `budget_tokens` approach found on earlier models.